**Q: I can call the Compliance API Security posture results endpoint with `read:compliance_org_data`. What more do I need to see who signed off on a control?**

Look at `attested_by`, which holds the user ID of the person who made the attestation, the recorded statement of how the organization stands on a control. To read it, a key needs one of these:

* both `read:compliance_org_data` and `read:compliance_user_data`
* `read:org_audit`

Your current scope is enough to call the endpoint but is only half of the first option. A qualifying key can read `attested_by` even for attestations made before you had access. The value is available only where the endpoint returns it, so do not expect an attester for every control in the response.